# Q&A: Multi-Platform Native Meeting SDK Delivery in the Zoom Plugin for Claude

**Q: We want Zoom meetings built into our Android app, our iOS app and a couple of other native clients. Does the Zoom plugin for Claude cover doing all of them together?**

A: It does. The partner-built Zoom plugin for Claude, kept in the GitHub repository anthropics/knowledge-work-plugins, includes a use case titled "Native Meeting SDK Multi-Platform Delivery". That use case is a flow for shipping one embedded Zoom meeting capability across several native stacks, and it names four of them: Android, iOS, macOS and Unreal. Its goal is consistency. The meeting feature should behave the same way on each stack, and the authentication patterns should match from one client to the next. The plugin as a whole helps plan, build and debug Zoom integrations, and this use case is its route for multi-platform native delivery.

**Q: When is the Zoom plugin's multi-platform native flow actually the right one to pick?**

A: The Zoom plugin for Claude lists three situations for its "Native Meeting SDK Multi-Platform Delivery" flow. The first is a team shipping a shared meeting feature set across multiple native clients. The second is a need for consistent auth/signature handling and role policy across platforms, so that each client follows the same rules. The third is a need for version-drift guardrails, meaning protection against platform versions moving apart, together with staged rollout checks for each platform. A project that embeds Zoom meetings in, say, both an iOS client and a macOS client with one feature set matches the first case directly.

**Q: I assumed the oauth skill would come first, since authentication usually does. Is that how the Zoom plugin orders its skills for multi-platform native work?**

A: No, oauth is the final link. A skill chain is the ordered list of the plugin's skills that a use case draws on, and for "Native Meeting SDK Multi-Platform Delivery" in the Zoom plugin for Claude it has six entries:

1. `meeting-sdk`
2. `meeting-sdk/android`
3. `meeting-sdk/ios`
4. `meeting-sdk/macos`
5. `meeting-sdk/unreal`
6. `oauth`

The chain opens with the root Meeting SDK skill, moves through the four platform skills in the order Android, iOS, macOS, Unreal, and closes with `oauth`. Placing that skill last does not push auth matters to the end of the project: the use case's typical flow begins by standardizing server-side signing and role policy.

**Q: My understanding is that you settle signing on the server one time and every native app shares it. Is that what the Zoom plugin recommends?**

A: Yes. In the typical flow that the Zoom plugin for Claude gives for multi-platform native Zoom Meeting SDK delivery, step one reads: "Standardize server-side signing and role policy once." Two things get fixed at that point, the signing done on the server and the role policy, and the single standard then applies to all of the platforms involved: Android, iOS, macOS and Unreal. This step comes ahead of any per-platform UI validation or custom UI work, and it matches one of the flow's stated purposes, keeping auth/signature and role policy consistent across platforms.

**Q: Our designers are eager to get a custom meeting interface onto iOS right away while the other platforms catch up. Any reason to hold off?**

A: The Zoom plugin for Claude orders the work the other way around. Its flow for multi-platform native Zoom Meeting SDK delivery first validates a baseline on every platform: joining and starting a meeting with the default UI. Platform-specific custom UI features are added only after baseline parity, which means each platform has reached that same baseline. For your team, the default UI join/start check would need to be validated on iOS and on each of the other native clients, such as Android, macOS or Unreal, before the custom iOS interface goes in. These are steps two and three of the five-step flow.

**Q: Pre-release checks: one pass for the whole product, or per platform?**

A: Per platform. The Zoom plugin for Claude, in its flow for multi-platform native Zoom Meeting SDK delivery, makes this step four: "Maintain a version matrix and run upgrade checks per platform before release." There are two parts to it. The version matrix is a record of versions across the platforms, and it is maintained over time. The upgrade checks run separately for each native stack being shipped, whether Android, iOS, macOS or Unreal, and they happen ahead of the release. This step corresponds to one of the reasons for choosing the flow, the need for version-drift guardrails.

**Q: After years of SDK work I never expect docs and packages to agree perfectly. Does the Zoom plugin's multi-platform flow account for mismatches like that?**

A: It gives them a step of their own. The fifth and last step of the typical flow for multi-platform native Zoom Meeting SDK delivery, in the Zoom plugin for Claude, is: "Track contradictions between wrapper docs, package artifacts, and API references." Three kinds of material are compared there: the wrapper documentation, the package artifacts, and the API references. Where they disagree, the team tracks the contradiction. This follows the four earlier steps of standardizing signing and role policy, validating the default UI baseline, adding custom UI after parity, and keeping a version matrix with per-platform upgrade checks.